**Q: Where do I put standing directions for a Claude project? And do my personal preferences get switched off once I do?**

Standing directions go in the project instructions. Click "Add" or "+" next to "Instructions" in the project to open the instructions panel, write what you want, and click "Save instructions."

Saved instructions apply to every chat in that Claude project, so a line like "Use a professional but conversational tone" doesn't need repeating at the start of each conversation.

Your preferences aren't switched off. Project instructions work alongside any user preferences you've set, so both are in play when you chat inside the project.